**So if I ask the morning pulse for August 31, `day_records.json` just has one record for that day, correct?**

Not quite. In the morning-plant-pulse skill of Anthropic's Claude for Manufacturing plugin, the compute engine `pulse_compute.py` writes `day_records.json` with one record per production day that the exports cover. Each record carries every field of the contract in `shared/contracts/pulse-day-record.md` and is keyed `<site>_<YYYY-MM-DD>`. The day you asked for, for example with `--day 2026-08-31`, is the record marked `backfilled: false`. The remaining records are the first-run back-fill, covering the other production days in the exports.